**The logged shutdown time and its parts**

The shutdown time that a Claude Code self-hosted runner logs at startup is a sum:

| Part | Default |
| :- | :- |
| `--drain-wait-sec` | 0 seconds |
| `--session-stop-grace-sec` | 5 seconds |
| `--post-session-hook-timeout-sec` | 60 seconds |
| Fixed headroom | 15 seconds |

At defaults the total is 80 seconds, the time the runner can need after `SIGTERM` to shut its cloud sessions down cleanly. Setting `--push-outcome-on-release` adds 30 more seconds. Runners are part of self-hosted environments, in public beta on Team and Enterprise plans.